**Q: My check for "this file has an expiry" is `"expires_at" in file`. Safe for Claude uploads?**

Not with current code. In the Claude Files API, `expires_at` tells you when a file expires. When you call `client.files` with no beta header (TypeScript SDK 0.119.0 or later), a file without an expiry still has the field, set to `null`, so your presence test would be true for it too.

Your test matches the older behavior: requests that send the `files-api-2025-04-14` beta header get `expires_at` back only when an expiry was set. Drop that header and test the value instead:

```typescript
if (uploaded.expires_at !== null) {
  console.log(`Expires at: ${uploaded.expires_at}`);
}
```